**The Claude Code GitHub Action Roadmap: Purpose and Structure**

Claude Code Action is a general-purpose Claude Code action for GitHub pull requests (PRs) and issues that can answer questions and implement code changes. Anthropic keeps it in the GitHub repository anthropics/claude-code-action. That repository contains a file named ROADMAP.md, titled "Claude Code GitHub Action Roadmap", which was written for the beta of the action and outlined its path to `v1.0`.

Two cautions came with the plan. Its items are "not necessarily in priority order", so a feature's position in the list does not establish its importance. The roadmap also described itself as the maintainers' current vision for reaching `v1.0`, subject to change based on user feedback and development priorities.

Under the heading "Path to 1.0" the document listed eight items, and two of them are struck through.

The first struck-through item is "Ability to see GitHub Action CI results". CI stands for continuous integration, the automated checks that run on code changes. This feature was meant to let Claude look at CI failures and make updates to PRs that fix test failures, lint errors and the like.

The second is "Support triggering @claude from bot users". An @claude mention is one of the contexts in which the action activates, and this item was meant to allow automation and bot accounts to invoke Claude.

At its end the roadmap turns to readers. The maintainers say they welcome feedback on the planned features and are open to suggestions for new features not on the list. Anyone interested in contributing to a planned feature is asked to open an issue to discuss implementation details.